The reach of the Admin API's project tag endpoints ends at the boundary of the calling organization. These beta endpoints let an eligible Claude Enterprise organization read and set project tags, which are labels such as `cost_code` set to `CC-4410` on claude.ai projects. If a request names a project that belongs to some other organization, the response is a `404` error, so the caller can neither see nor change that project's tags.